Educating prospects, qualifying sales, speeding up onboarding, and proactively guiding customers to success are roles that one company envisions for AI agents beyond basic support. Its CTO, Ashwin Sreenivas, tied the idea to learning how an organization wants to interface with its customers: "Once we understand that core DNA, we can help scale it across every touchpoint." The vision is Decagon's, as described in Anthropic's case study on its Claude-powered customer support agents.